A public link for a shared Claude chat opens a snapshot of that conversation to anyone who holds the link. The person opening it does not need a Claude account and does not have to sign in. The shared page is view only: a viewer can read the exchange but can't continue the chat by sending messages of their own. Users on the Free, Pro, Max, and Ultra plans can create these links.